**Q: I own our GitHub organization and my membership is public, yet after `mcp-publisher login github` I can only publish MCP servers under my own username. What did I misconfigure?**

Nothing. The interactive device flow behind `mcp-publisher login github` cannot currently publish to an organization namespace (`io.github.<orgname>/*`) on the official MCP Registry, which is in preview. That flow authenticates against a GitHub App, and GitHub App user tokens cannot read organization memberships. GitHub returns an empty list, so the registry sees no organizations you own and grants only `io.github.<your-username>/*`.

Everyone is affected, whatever their role and whether or not their membership is public. The tracking issue is #1468 in modelcontextprotocol/registry. For now, publish through GitHub Actions or log in with a Personal Access Token that can read your organization role.